A data scientist joining an agent team asks how a reviewer's correction ends up improving the next test round. Anthropic's article "Don't let infrastructure slow down your agent build" lays out the loop in seven steps:

1. Closed cases from a frozen copy of real data load into the test case schema beside the ones experts wrote.
2. The evaluation harness, which runs and grades tasks, takes the test cases and an agent config.
3. The harness starts trials in the agent runtime.
4. The agent's tool calls go through the MCP gateway to the frozen copy.
5. Transcripts are stored in the observability platform.
6. Experts review the transcripts there.
7. Their new test cases and rule fixes go into the next run.

The correction she asked about enters at steps 6 and 7. Backend access and capacity apply to the live systems on the production route.